**We set `CLAUDE_CODE_AUTO_MODE_SERVER` to `0` so Code sessions in Claude Desktop on 3P don't send session details to Microsoft Foundry. That keeps working indefinitely, doesn't it?**

It stops working on February 16, 2027, at 10 AM Pacific Time (18:00 UTC), when Claude Code's built-in Auto mode safety check ends. After that, sessions ask your provider to review actions even if `CLAUDE_CODE_AUTO_MODE_SERVER` is `0`. Each request that asks for the review describes the session to the provider, with details such as folder paths and a user name.

If you rely on that variable to stop Code sessions from sending those details, turn off **Allow Auto mode** (`autoModeEnabled`) before the check ends. Auto mode then leaves the Claude tab and the Code tab once each user quits and reopens Claude Desktop.